`[Net.ServicePointManager]::SecurityProtocol` is the setting that enables TLS 1.2 in Windows PowerShell 5.1, one fix for TLS errors during a Claude Code install. Set it to `Tls12`, then run the Claude Code installer in that same PowerShell window:

```powershell
[Net.ServicePointManager]::SecurityProtocol = [Net.SecurityProtocolType]::Tls12
irm https://claude.ai/install.ps1 | iex
```

It addresses failed TLS handshakes, which PowerShell reports with messages such as `Could not create SSL/TLS secure channel`.